A top-level effort change between two Claude API requests affects cached tools and the cached system prompt only on some models. On Claude Opus 5, Claude Sonnet 5, Claude Fable 5, Claude Mythos 5 and earlier models, that part of the prompt cache can miss. On other models it is kept. Cached messages are a separate matter: they can miss after such a change in both groups of models.